**Besides running queries, what can Claude look up in New Relic through the connector?**

Through the New Relic connector, Claude can find things and review alerting state. On the finding side, it locates entities, dashboards and related services. On the alerting side, it reviews alert policies, open issues and incidents. Someone picking up an incident could ask Claude to find the entity involved, identify the services related to it, and then go over the open issues and the alert policies. All of this is lookup and review, since the New Relic connector for Claude is read-only.